**MCP tool search auto mode**

MCP tool search auto mode was enabled by default for all users in Claude Code 2.1.7. When MCP tool descriptions exceed 10% of the context window, the mode automatically defers them instead of loading them upfront, and they are discovered through the MCPSearch tool. This reduces context usage for users who have many MCP tools configured. To disable the behavior, users can add `MCPSearch` to `disallowedTools` in their settings.